A student building a recipe-scaling app over a weekend creates a new account for the Claude API and looks for a starter balance to test a few requests. She finds none and wonders whether signup went wrong.

Nothing is broken. The Claude API has no free tier and no self-serve trial, and new accounts don't include free credits. She needs one of three routes to get started. She can buy credits on the Billing page of the Claude Console, at `platform.claude.com/spending/billing`, where the minimum purchase is $5 USD. If she has a Claude Max, Ultra, or Team plan, she can claim the monthly API credits that the plan includes. The third route, contacting sales about a trial, is meant for people evaluating the Claude API for enterprise use, so a weekend project points to one of the first two.